Mateo's Go front end shows a research agent's activity, and users complain that they want to see progress incrementally. He also fetches every page of a list just to display the newest items first.

Claude Managed Agents support in the Anthropic Go SDK (anthropic-sdk-go) addressed both in version 1.55.0 (2026-06-30), which added event delta streaming and reverse pagination. That release also added agent overrides, vault credential injection scoping, and agent and deployment webhook events.

Two later releases matter when he picks a version. In 1.57.0 (2026-07-10) the SDK began gating session tool calls on `evaluated_permission`, a behavior change he should test when upgrading. Version 1.59.0 (2026-07-22) added model effort, initial session events and threads delta streaming. If Mateo wants deltas for threads as well as events, he needs 1.59.0 or later.